Claude for small business is Anthropic's offering for owners who want help running and growing a company. It is built around ready-to-run workflows that the owner signs off on. According to Anthropic, these workflows close the books, forecast cash, prepare payroll and create reports. On the growth side, they answer leads, draft proposals, and plan, make and measure marketing campaigns. The owner keeps making the calls and gives the sign-off.